A gym chain forwards members' chat messages straight to an agent that can change memberships. The developer expected the server's automatic check to distinguish a member's request from the company's own instructions.

In Claude Managed Agents (beta), the `auto` permission policy, under which the server evaluates each tool call, does not draw that line. It treats text in `user.message` events and the description in a `user.define_outcome` event as the developer's instruction, and that includes relayed end-user text. A member's forwarded demand for an upgrade therefore reads as an instruction from the gym's application.

`auto` can also read earlier tool results, and text in a result can influence how the server evaluates a later call. A fetched page or a looked-up note is such a result. Where member text or tool-result text should not be enough to trigger the membership tool, set its policy to `always_ask`, which holds the call for approval.